Three questions decide whether Anthropic's Python example asks for a summary after a turn. Does input plus output usage pass a threshold placed near the real input budget, counting the reply since it will be resent? Are more turns still to come? Is the slot for a compaction request empty? The third question is the one that background compaction, a Claude API beta, adds to the regular loop's check. Here `pending` is the outstanding request's future and `QUESTIONS` lists the turns:

```python
if (
    response.usage.input_tokens + response.usage.output_tokens > COMPACT_AT_TOKENS
    and turn < len(QUESTIONS)
    and pending is None
):
    sent = len(history)
```